**Q: Someone told me Claude came up with the idea of getting therapists to recommend Respiro, and that it worked. Is that accurate?**

It is, according to Anthropic's May 1, 2026 profile of Respiro's creator, Kostiantyn Vlasenko. Claude suggested reaching out to psychologists and mindfulness practitioners who could recommend the stress management app to their clients. Vlasenko said this was a growth strategy he never would have thought of himself. He tried it, and practitioners started recommending Respiro. The suggestion came alongside other marketing help from Claude, which included setting up analytics in Amplitude, writing blog posts and helping to create TikToks.